**Q: Does the PHP library for Claude ship constants for choosing a model? I'd like to reference one by name in code.**

Yes. The Anthropic SDK for PHP provides model constants on `Anthropic\Messages\Model`, for example `Model::CLAUDE_OPUS_5_6`. Import `Model` and pass the constant as the `model` argument of `$client->messages->create()`:

```php
<?php

use Anthropic\Client;
use Anthropic\Messages\Model;

$client = new Client(apiKey: getenv('ANTHROPIC_API_KEY') ?: 'my-anthropic-api-key');

$message = $client->messages->create(
  maxTokens: 1024,
  messages: [['role' => 'user', 'content' => 'Hello, Claude']],
  model: Model::CLAUDE_OPUS_5_6,
);
```

Watch the namespaces: `Model` sits under `Anthropic\Messages`, while the client is `Anthropic\Client`, so the file needs a separate `use` statement for each.